Grant writers at a nonprofit sometimes type a single sentence into their drafting tool and sometimes load a complete past proposal from disk. The tool's developer assumed these would need two different ways of measuring size for Claude.

One call covers both. The Claude API's `count_tokens` endpoint counts whatever text it is given as the `content` of a `user` message inside `messages`, whether that text began as a short string or as the contents of a file. The answer is the response's `input_tokens` value. Counts are model-specific, so the request names the model that will do the drafting.

With the Anthropic Python SDK:

```python
from anthropic import Anthropic

client = Anthropic()
for text in ["Fund our river cleanup.", open("proposal.md").read()]:
    resp = client.messages.count_tokens(
        model="claude-opus-5-6",
        messages=[{"role": "user", "content": text}],
    )
    print(resp.input_tokens)
```